**Telling ints from floats after both become numbers**

The migration rulebook maps Python's int and float to a single TypeScript number type, so a port of toml 0.10.2's encoder must decide which kind of value it holds. The proposed test was `Number.isInteger`, explicitly not `isSafeInteger`. One loss would be declared and accepted: floats with integral values print without a trailing `.0`. Writing it down would let the parity harness normalize the difference instead of leaving every translator to find it again. The proposal is Amendment 4 of the run1-toml difference report, in Anthropic's code-migration-kit-with-claude-code repository.